Shoppers on a furniture retailer's site chat with an agent about room layouts. When a sofa goes out of stock mid-conversation, the backend pastes a note into the shopper's next message, prefixed with "SYSTEM:". The developer dislikes mixing the store's notices with the customer's words.

Claude Managed Agents (beta) already separates the two. Events in a session flow in both directions, and the ones that an application sends to the agent come in two kinds. The `user.*` events start a session and steer it as it progresses; the shopper's request travels as a `user.message`, one member of that family. A `system.message` event appends system-level context, which is where the stock notice belongs. In the other direction, the session sends its own events back to the application.